The help desk at a regional college keeps getting tickets about add-ons that lecturers put into Claude Desktop themselves, some from catalogs the lecturers added and some as individual plugins. The desktop administrator wants to decide centrally whether either route is open.

Two boolean managed configuration keys cover this, both added in Claude Desktop v1.37937.0 (2026-08-25). `userPluginMarketplacesEnabled` governs whether user-added plugin marketplaces are allowed, and `userPluginUploadsEnabled` governs whether user-added plugins are allowed. With MDM, the administrator deploys those names through a plist or the registry. In JSON configuration, meaning a local file or bootstrap remote configuration, both keep the same names and sit under `plugins`. To close both routes, he writes:

```json
{
  "plugins": {
    "userPluginMarketplacesEnabled": false,
    "userPluginUploadsEnabled": false
  }
}
```